**Q: My coworker and I both have a profile called `default` and both signed in to claude.ai. Claude Code uses her profile but uses my claude.ai login. How can that be?**

Compare the auth modes of the two profiles. The active Anthropic profile is the one set by the `active_config` file in the Anthropic configuration directory, or a profile named `default`, and its rank in Claude Code depends on its mode. With `oidc_federation` (Workload Identity Federation), it comes ahead of a claude.ai login. With `user_oauth` (from `ant auth login` or a Console sign-in without an API key), it comes behind a claude.ai login that still works. A federation profile on her machine and a `user_oauth` one on yours would produce exactly this split.